**Internal processes and data location at Anthropic**

Internal processes at Anthropic include safety-related review, product support and incident response. For these purposes, Anthropic may process data from its commercial products, such as Claude Enterprise and the Anthropic API, in countries where Anthropic or its affiliates operate. This processing is stated in addition to two other location facts: customer traffic may by default be routed to select countries in the US, Europe, Asia and Australia, and data is stored in the US.